**A trace shows the tool call but not its content**

Oleg is debugging why Claude Code went down the wrong path after running a test suite. He can follow the session in his trace viewer, yet he has been asking developers to paste in what the tool printed.

Claude Code's OpenTelemetry export can record that itself. Setting `OTEL_LOG_TOOL_CONTENT=1` logs tool content in the `tool.output` span event. The variable is disabled by default, and it requires tracing, the optional export of distributed traces. Oleg already has tracing running, so he adds one line:

```bash
export OTEL_LOG_TOOL_CONTENT=1
```

Long output is truncated at the content limit, which is 60 KB by default and is set through `CLAUDE_CODE_OTEL_CONTENT_MAX_LENGTH`. The variable covers that span event only. Span attributes carry tool content under their own separate gates.